**Q: We have Red Team Access in Claude Console. If we add one person too many, does only that person get blocked? And do admins count?**

The effect is wider than one person. Under Anthropic's Cyber Verification Program (CVP), Red Team Access and Specialized Access have a seat limit. If your organization goes over its tier's limit, every workspace loses CVP access until you're back within it.

Admins do count: every organization admin takes up a seat, so include them when you plan who to add. For both tiers, Claude Console shows how many seats you're using, so check that number before adding users to a CVP workspace or promoting someone to organization admin.